`/project` is the Claude Code command (2.1.345 or later) that sets which Claude Enterprise project a user's spend is attributed to. The user signs in with their Claude account on their own computer and runs it with the project's ID or URL:

```
/project PROJECT_ID
```

The choice lasts until Claude Code restarts. In the terminal, adding `--save` keeps it for that folder. A project that an admin set with the `attributionProject` setting can't be changed with `/project`.